**Q: I'm new to competitive research and my manager asked which parts of a disease area are already packed and which are wide open. Could the DrugBank plugin in Claude help with that kind of overview?**

It can. DrugBank calls this a landscape analysis. The DrugBank plugin for Claude maps the drugs, targets, trials and sponsors in a disease area, so you can see where it is crowded and where it is underexplored. The same mapping can be run on a drug class instead of a disease area. If you ask, the connector can also build a landscape, either with `build_landscape` or with the landscape builder agent through `run_agent`. An active Biopharma OS account is required.